# Sweep Mode and Direct Query Mode Compared

The privacy-legal plugin in anthropics/claude-for-legal gives its policy-monitor skill two ways of finding gaps in a privacy policy. Sweep mode scans saved outputs, such as privacy impact assessments. Direct query mode checks one proposed practice that the user describes. Both use the labels REQUIRED and ADVISABLE, with REQUIRED the more urgent.

| | Sweep mode | Direct query mode |
|---|---|---|
| Started by | No argument, or `--sweep` | A description of a proposed practice |
| Title | "Privacy Policy Monitor — Sweep Report" | "Privacy Policy Check" |
| Opens with | Date, outputs scanned and new since the last sweep, counts of REQUIRED and ADVISABLE gaps | A bottom line: POLICY UPDATE REQUIRED, ADVISABLE or NO UPDATE NEEDED |
| Sections | REQUIRED updates, ADVISABLE updates, No action needed, Next steps | What's covered, what's missing, what conflicts, timing |

In the direct query output, each missing item states why the gap matters (a legal, reputational or consistency reason) and offers suggested language.

**Deadlines.** The sweep report's next steps call for a decision on each REQUIRED update before the associated feature or processing goes live, or immediately if it is live already. They treat ADVISABLE updates as lower urgency but worth handling at the next policy refresh, and they give the next scheduled sweep date. The direct query output puts timing in one line: "Policy update should happen before this goes live." when any gap is REQUIRED, and "Can proceed; update at next policy refresh." when the gaps are ADVISABLE.

**Intake.** Direct query mode is designed for speed. Faced with a vague description, Claude is instructed to ask one clarifying question and then proceed, with no long intake.